`unsupported_request_behavior="continue_unthreaded"` is an option on the Python SDK's helper for message threads, a beta Claude Messages API feature that keeps a conversation on the server. With it, the helper sends requests without the `thread` field if the API refuses threads, as it can for an organization with HIPAA readiness enabled. TypeScript spells it `unsupportedRequestBehavior: "continue_unthreaded"`.

```python
import anthropic

client = anthropic.Anthropic()
thread = client.beta.messages.thread(
    model="claude-opus-5-6",
    max_tokens=16000,
    system="You are a support agent for Acme. Keep replies short.",
    unsupported_request_behavior="continue_unthreaded",
)
```